**Decision Guide: What Claude Can Reach Through Granola**

Granola, billed in the Claude Marketplace as "the AI notepad for meetings," can be added to Claude as a plugin for asking about notes, transcripts and meeting context. The questions below help a Granola user work out what the plugin will cover.

**Can you open the note in Granola yourself?** If you cannot, Claude will not see it either. The plugin shows Claude only notes that you already have access to.

**Do you need transcripts or your full meeting history?** Both call for a Business or Enterprise plan on Granola. Of the three kinds of context that the plugin supplies (notes, AI summaries and full transcripts), transcripts are the kind that the listing ties to a plan.

**Do you want exact quotes?** The plugin can pull them from transcripts, so the Business or Enterprise condition applies here too.

**How will you locate the meeting?** You can search by topic, person, company or date, or you can browse your Granola folders.

**Are slides part of the question?** Slides, charts and designs shared in meetings become visible to Claude with Granola's Snapshots feature turned on.

**Is the matter about your account or workspace?** The plugin lists four account-related tools: `get_account_info`, `switch_workspace`, `sign_out` and `give_feedback`.